A stargazing app is choosing a model and a host for its sky-chart feature, where a remote tool plots tonight's constellations. The rest of the app runs on `claude-sonnet-4-6`, and the team would like to reuse it.

That choice rules out pictures. The MCP connector, which reaches remote Model Context Protocol servers from the Messages API, returns tool images as a beta under the `mcp-client-2026-11-21` header, but the API always leaves them out on:

- Claude Mythos Preview
- Claude 4.7 or earlier models, which includes `claude-sonnet-4-6`
- Microsoft Foundry deployments hosted on Azure

A later model such as `claude-opus-5-6`, outside an Azure-hosted Foundry deployment, avoids these three cases. One more model-related case is possible: an image that the tool returns after a fallback model has taken over can be omitted too. Wherever an image is dropped, a `text` block replaces it and the response continues.